**Q: With `private_key_jwt` elsewhere, my app signs its own JWT. Same pattern for Claude Platform OAuth?**

Close, but the signer differs. Claude Platform OAuth (beta) uses a variation of that method: the client assertion is a short-lived JWT that your identity provider signs, and your back end sends it to authenticate your OAuth app. JWT client authentication (RFC 7523) applies at the pushed authorization request (PAR), token, and revocation endpoints. Put these in the body of each `POST`, never the query string:

```
client_id=<your client ID>
client_assertion_type=urn:ietf:params:oauth:client-assertion-type:jwt-bearer
client_assertion=<JWT from your identity provider>
```

The assertion's `aud` is your app's configured audience, not the client ID or the endpoint URL. A confidential client can instead send `client_secret` in place of the two assertion parameters.